# Translating infrastructure tickets into Anthropic Go SDK calls

Platform teams describe a deployment by cloud and endpoint. A Go developer has to turn that description into an import and a function. All imports below sit under `github.com/anthropics/anthropic-sdk-go/v2`, the Anthropic Go SDK, which has one subpackage per platform.

**Ticket A: "Claude is enabled on Amazon Bedrock."** The package is `bedrock`, but the ticket is incomplete, because the function depends on the endpoint. Ask which one is meant.

**Ticket B: "Use `bedrock-mantle`."** Call `bedrock.NewMantleClient`. This client targets that endpoint and streams over SSE, meaning server-sent events.

**Ticket C: "Use the `InvokeModel` API."** That API belongs to the `bedrock-runtime` endpoint. Pick `bedrock.WithLoadDefaultConfig(ctx)` or `bedrock.WithConfig(cfg)`. The Mantle constructor from ticket B does not apply.

**Ticket D: "We have Claude Models on Google Cloud (Google managed)."** Import `vertex`. Request the region and the project ID from the ticket's author, since both functions need them along with a context. `vertex.WithGoogleAuth(ctx, region, projectID)` needs nothing more. If the team gives you credentials to pass in, `vertex.WithCredentials(ctx, region, projectID, creds)` accepts them as its last argument.

**Ticket E: "We have Claude Models on Google Cloud (Anthropic managed)."** The name is close to ticket D, but the package is `googlecloud`, and its client is in beta.

**Ticket F: "Move to Claude Platform on AWS."** This is the `aws` package and not `bedrock`. Note on the ticket that the client is in beta.

**Ticket G: "The account is on Microsoft Foundry."** Import `foundry`.